A cancer research group has two needs this month. One member must check which mutations and gene fusions have been catalogued in tumors, and another needs a set of public scans to train an imaging model.

Claude Science, Anthropic's research app, lists two oncology skills, which are pre-built Python skills that work when enabled. The `cosmic-database` skill searches COSMIC for somatic mutations, the Cancer Gene Census, mutational signatures, or fusion events. It requires institutional authentication, so the first member needs that in place before searching. The `tcia-database` skill draws on The Cancer Imaging Archive and pulls DICOM imaging series from public cancer imaging collections for radiomics or model training, which gives the second member his scans. Each of them asks in plain language, and Claude writes and executes the query.